**My app already looks up Zoom Phone recordings by call ID. Downloading the recording needs a second scope, right?**

No, the two endpoints are mapped to the same scope. The granular OAuth scopes reference bundled with the Zoom plugin for Claude (anthropics/knowledge-work-plugins) lists `phone:read:call_recording` for both "Get recording by call ID" and "Download a phone recording". For each endpoint it appears in three forms:

```
phone:read:call_recording
phone:read:call_recording:admin
phone:read:call_recording:master
```

The shared scope applies to the recording download. The transcript is a separate case: "Download a phone recording transcript" is listed under `phone:read:recording_transcript`, a different scope name in the same Recordings group.